The `cold-start-interview` skill, which sets up the ai-governance-legal plugin in Anthropic's claude-for-legal repository, builds a fresh professional profile from two inputs: the user's typed answers and the documents they explicitly share. It tells Claude not to read the user's personal Claude history, unrelated conversations or home-directory CLAUDE.md, and not to fill gaps from prior sessions or user memory. If something relevant surfaces in the current conversation, such as a company mentioned earlier, Claude is to ask before using it.